**Can the PKCE verifier go straight into the Claude authorization URL, unhashed?**

*It would save me a hashing step in my Sign in with Claude (beta) integration.*

It can't. Sign in with Claude requires Proof Key for Code Exchange (PKCE), and the method must be `S256`. The code verifier is a random value that your back end creates for each sign-in, and the code challenge is its `S256` hash. Only the hash travels in the authorization URL, as `code_challenge`, next to `code_challenge_method=S256`. In Python, authlib does the hashing:

```python
import secrets
from authlib.oauth2.rfc7636 import create_s256_code_challenge

code_verifier = secrets.token_urlsafe(64)
code_challenge = create_s256_code_challenge(code_verifier)
```

Keep the verifier with the user's browser session and out of the URL. Your back end sends it to `auth.claude.com` afterward, along with the code, when it exchanges that code for an ID token.